A script that ranks Claude Enterprise users by dollars or tokens, or charts cost over time by model, product, region, context window, RBAC (role-based access control) group or service tier (standard vs. fast), must fetch long periods in pieces, because a single request spans at most 31 days. The start date has two bounds: it falls inside the last 365 days, and it cannot precede January 1, 2026. These rules belong to the Claude Enterprise Analytics API, the programmatic route to that data.